An event planner named Gareth gets a flood of vendor emails in the week before a conference and wants each one judged quickly as it arrives. He is choosing which model his classifier should call.

In Anthropic's email-agent demo, listeners (TypeScript files triggered by email events) call AI through `context.callAgent()`, whose `model` option accepts "haiku", "sonnet" or "opus". The demo's listener-creator skill recommends "haiku" for fast AI classification and says that it typically takes under 1 second ("< 1 second typical"). That figure is the skill's own and describes the typical case.

```typescript
const result = await context.callAgent<ResultType>({
  prompt: "Your prompt with email content",
  schema: {
    type: "object",
    properties: { field: { type: "string" } },
    required: ["field"]
  },
  model: "haiku" // or "sonnet" or "opus"
});
```

Gareth sets `model: "haiku"` for his vendor triage.